Covered Models, such as Claude Opus 5.6 and Claude Fable 5.2, require 30-day data retention. When an iOS or macOS app authenticated with App Attest calls one through the Claude API, Anthropic retains the response and the request, including the earlier messages that the request contains. Developers should declare this retention in their App Store privacy details and in their privacy policy.